**I'm on Max in Claude Desktop and can't find any setting named "Code execution and file creation." Where did it go?**

Look in Settings > Capabilities. If you have the updated Settings layout, that toggle is labeled Create and edit files, which may be why you missed it. Both names refer to the same switch, and turning it on lets Claude run code to generate Excel, PowerPoint, Word and PDF files. The path is the same on the web and in Claude Desktop for the Free, Pro, Max and Ultra plans. If you also want Claude to reach external data sources, toggle Allow network egress on.